A district technology coordinator keeps a shared folder of math quick-checks and wants to tell the handout from the answer guide just by looking at a browser tab. The `k12-check-for-understanding` skill in Anthropic's `anthropics/k12-teacher-skills` GitHub repository makes that possible. Its `references/output.md` file defines two HTML templates, one for students and one for the teacher.

Both start from the same shell: `<!DOCTYPE html>`, `<html lang="en">`, and a head with `<meta charset="UTF-8">`, a viewport meta and a `<style>` block. They differ in title and style rules:

```html
<title>CFU: [Topic]</title>
<title>CFU: [Topic] — Teacher Guide</title>
```

The first title belongs to the student file, which carries the base styles plus the student rules. The second belongs to the teacher file, which carries the base styles plus the teacher rules. CFU stands for check for understanding.